Once its long chat has been condensed, a home renovation estimator tries to hand the model a new pricing lookup, and the request fails with a 400 error.

Compaction on the Messages API summarizes a conversation at a token threshold, but it does not exempt the next request from prefix checks on thinking blocks, the model's returned reasoning. Anthropic tested this on November 9, 2026, on Claude Opus 5.5 and Claude Fable 5.2, with adaptive thinking, `prefix_mismatch_behavior` set to `"error"`, and a 50,000-token trigger. The reply held a compaction block followed by a thinking block. Sending it back with one new user turn succeeded. Adding a tool to `tools`, or rewording the system prompt, got the 400 error. One such conversation counted per model.

Under those settings, the estimator should resend that reply with `tools` and the system prompt unchanged, defining the lookup from the start.